A fund administrator cares about one token today and wants to fold away the rest. The dashboard from the tres-recon-gaps skill, part of the TRES Finance plugin for Claude Code, groups gaps by asset in collapsible blocks. Groups start open by default, and clicking anywhere on a group's header toggles it. The header's chevron rotates 180° when the group is open.

The header still summarizes a closed group. It shows a 36×36px purple-tinted avatar bearing 2-letter initials taken from the asset symbol, the name, the list of platforms, the number of rows and the net fiat gap. That net figure is colored blue or red according to its sign, so the administrator can read each asset's overall direction without opening its table.